Shoppers at a camera store type questions into a chat box, and the backend fetches matching buying-guide snippets from the store's own index. Each hit has a link, a headline and a few lines of text. The developer wants to hand Claude those three parts separately and learn which hit an answer drew on.

`SearchResultBlockParam` in the Claude API C# SDK has that shape. `Source` says where the hit came from, such as `"https://docs.example.com/api"`. `Title` is its name, such as `"API Reference"`. `Content` is a list of text items, and `Citations` turns citing on. The block joins the user message's `List<ContentBlockParam>` beside the question.

```csharp
Content = new List<ContentBlockParam>
{
    new SearchResultBlockParam
    {
        Source = "https://shop.example.com/guides/lenses",
        Title = "Lens Guide",
        Content = [new() { Text = "A 50mm lens suits portraits." }],
        Citations = new() { Enabled = true },
    },
    new TextBlockParam { Text = "Which lens is good for portraits?" },
},
```

Citations of such a block come back as `CitationsSearchResultLocation`, which exposes `CitedText` and `Source`.